An authentication error from a meeting-ai tool is one case that the Meeting.ai plugin for Claude assigns to a specific skill. Being asked to sign in or authorize is another, as is wanting to connect Meeting.ai or asking how to change which workspace the Meeting.ai connector uses. On the plugin's Claude marketplace listing, the skill described for these cases is meeting-ai-setup.